Two payment records whose payee names differ only by a middle initial may or may not refer to one person, and the decision is left to a human. Claude's job in that case is to flag the similar names instead of combining them on its own. The rule, "Do not merge payees automatically," appears among the prohibitions in the `tax-prep` skill of Anthropic's small-business plugin.